Oleksandr follows Model Context Protocol (MCP) development closely, and he expects a security hole patched shortly before release to come with a public write-up of the vote and test results. He finds none and suspects that the usual record-keeping was skipped.

For a critical fix after MCP's hard freeze, the primary release manager records the vote, the decision, and the validation results. Security-sensitive details are handled differently: they follow MCP's security disclosure process. During an embargo, the period in which those details are held back, the decision and validation record stays in a restricted channel.

The record is delayed, not withheld for good. It is published when disclosure permits, and that is when Oleksandr can read it. A contributor working on such a fix should route the sensitive details through the security disclosure process.